A HIPAA-ready Claude Enterprise organization can't turn on member data export. Its users therefore can't import claude.ai chats or projects into Claude Desktop on 3P, the desktop app that routes inference through a third-party provider. They can still import Cowork and Claude Code sessions that are already on their computer, provided the admin doesn't limit import to specific organizations.